`$client->beta->messages->batches` is the beta counterpart of `$client->messages->batches` in the Claude API PHP SDK. It works with Message Batches, groups of message requests submitted together, under the same names as the non-beta path. It also accepts a `betas:` argument on two methods, `create()` and `resultsStream()`.

```php
$batch = $client->beta->messages->batches->create(requests: [...], betas: [...]);
foreach ($client->beta->messages->batches->resultsStream($batch->id, betas: [...]) as $entry) {
    echo $entry->customID, "\n";
}
```